The data retention exemption lets Covered Models (the models that require data retention) run under a vendor's Legacy zero data retention (Legacy ZDR) for a company that Anthropic approved through that vendor's link. It has limits. The exemption applies only when the vendor has Legacy ZDR and has also completed its own steps with Anthropic. Cyber Verification Program requests fall outside it.